**Itemizing a month of spend for each Claude model**

An itemized view of spend has eight rows per model: `web_search`, `code_execution`, `session_usage`, and five `tokens` rows that cover the token types (`cache_read_input_tokens` is one). Grouping by `model`, `cost_type`, and `token_type` together produces it, with each row's cost in cents. The Python SDK method is `client.beta.organization.analytics.cost.list`, from the Usage and Cost Analytics API (beta).

```python
import anthropic

client = anthropic.Anthropic()

items = client.beta.organization.analytics.cost.list(
    starting_at="2026-09-01T00:00:00Z",
    ending_at="2026-10-01T00:00:00Z",
    group_by=["model", "cost_type", "token_type"],
)

for row in items:
    print(row.group.model, row.group.cost_type, row.group.token_type, row.cost.amount)
```